An administrator reading a Claude Console organization's usage report may spot a service account that nobody on the team created and that is missing from the team's list of service accounts. Running Claude Managed Agents explains it: some sessions, though not all, have their usage attributed this way. The legacy Usage and Cost API records that usage under an Anthropic-managed service account whose ID begins with `svac_`.